**Q: I've sat through plenty of courses that left me with nothing but notes. Do I come out of the Claude Academy course for scientists with anything I can keep using in the lab?**

You build three things in AI Fluency for Scientists, the beta course on Claude Academy. One is a workspace where Claude already knows your research, so you can stop explaining it. Another is an agent that finds the new papers in your field and sends its report to you every week. The last is a five-task benchmark, which shows whether a newly released model is better at your own work. All three are made around your research, and most lessons in the course are hands-on exercises in Claude.